**Q: I closed my terminal halfway through a refactor yesterday. Do I have to explain the whole thing to Claude Code again?**

No, because Claude Code saves every conversation locally. From the directory you were working in, run:

```bash
claude --continue
```

That resumes the most recent session in the current directory, so a task can stretch over several sittings without you restating the context. The directory matters: if the one you're in has no session yet, the command prints `No conversation found to continue` and exits. To pick a session from a list rather than take the latest one, use `claude --resume`.